An elevator maintenance firm copied its fault-log settings from an old config file: host `faultlog`, backup `https://logs.example.com:443`, path `api/faults`. Storing the service token for Claude with those values fails every time.

Each value breaks a format rule of the Claude Tag API (beta; Claude Enterprise organizations only). A credential's `allowed_hosts` list can't hold an IP address, a name with no dot such as `faultlog`, or a host with a scheme or port. Its `path_prefixes` list can't hold a prefix that lacks a leading `/`, or one that is `/` alone. If any field is refused, the add request stores nothing.

These entries have the accepted form:

```json
{
  "allowed_hosts": ["logs.example.com"],
  "path_prefixes": ["/api/faults"]
}
```

To cover every path, the developer omits `path_prefixes` instead of sending `/`.